A point-of-sale vendor's desktop tool in C# sends dealer inquiries to Claude and should display the extracted contact. The developer's instinct is to grab the first item in the response's content and deserialize it by hand.

The Claude C# SDK has already done the deserializing. In a structured outputs call made with `Create<T>()`, where the type `T` defines the JSON schema for the reply, every text block is parsed back into `T`, and `block.Parsed()` exposes the value. A LINQ chain finds the first one:

```csharp
var response = await client.Messages.Create<ContactInfo>(new MessageCreateParams
{
    Model = Model.ClaudeOpus5_6,
    MaxTokens = 1024,
    Messages = [new UserMessageParam { Content = inquiry }],
});

if (response.Content.Select(block => block.Parsed()).OfType<ContactInfo>().FirstOrDefault() is { } contact)
{
    Console.WriteLine(contact);
}
```

`OfType<ContactInfo>()` keeps only values of the right type. The pattern `is { } contact` skips the body when none exists, so the tool never touches a missing object.